**`scan_pending` (Claude API Plugins error)**

`scan_pending` is an error code of the Claude API's organization Plugins resource, returned with HTTP status 409. It says that the content scan of the Plugin version named in `plugin_version_id` is still running. The remedy is to retry once the scan finishes. Its `details` are a `ScanPendingErrorDetails` object with these fields:

```
error_code: "scan_pending"
plugin_version_id: string
```